**Two teams in one policy's `groups` list**

The `groups` list in a Claude apps gateway policy's `match` can hold both team groups at once, but this is broader than a dedicated pair group. If `team-platform` and `team-data` are listed together in one policy, every member of either team can bill either team's Amazon Bedrock application inference profile. A separate group such as `team-platform-and-data` limits that choice to the developers who are added to it.